A computer science student, Mei, has the login code for Claude Code on her clipboard. She pastes it at the interactive login prompt in Windows Terminal several times, and nothing shows up.

Most likely, her terminal's paste binding isn't reaching the input field. The first remedy is the terminal's alternate paste shortcut, which in Windows Terminal is often right-click or Shift+Insert. If that fails as well, she can sign in with a command that reads the pasted code from standard input:

```bash
claude auth login
```

This fallback covers logins in WSL2, SSH sessions, and containers, and it also applies on native Windows or in any other terminal where pasting into Claude Code's interactive prompt fails.